`GET /v1/compliance/apps/chats`, the "List chats" operation of Anthropic's Compliance API, lists chat metadata and offers filtering for targeted compliance review. Results come back in chronological order, with time ascending, according to the `order_by` key. When two chats tie on that key, their id decides the order.

```http
GET /v1/compliance/apps/chats
```